The `tab_opened` entry, which announces a new tab in the Claude API's browser use tool (`browser_toolset_20260801`), is not sent for a tab opened during a call that failed. The entry lives in the `state_changes` of a `browser_state` block, and error results (`is_error: true`) carry no such block. The tab instead appears in the `tabs` inventory, the full list of open tabs, of the next successful result.